A payroll journal entry built from a proposed run can fail to reconcile to the bank. If the business owner changed a line at the final step, the payroll that went out is no longer the payroll that was proposed, and the books would record the wrong figures. To avoid this, Claude is instructed to wait until the run has been submitted before posting anything to the ledger. The instruction appears in Books Sync, a reference file of the payroll-prep skill in Anthropic's small-business plugin.